**Q: After the user answers an elicitation form, I was planning to merge their answers into the tool's `arguments` and call again. Is that how MCP expects it?**

No. In Model Context Protocol (MCP) version 2026-07-28, the retry repeats the original tool `name` and `arguments`, and the answers travel separately in `inputResponses`. Each answer goes under the same key that the server used for its request in `inputRequests`. If the server asked under `bookingConfirmation`, the retry's `params` include:

```json
"name": "bookVacation",
"arguments": {
  "outboundFlight": "EX101",
  "returnFlight": "EX102",
  "hotelId": "beachfront-hotel"
},
"inputResponses": {
  "bookingConfirmation": {
    "action": "accept",
    "content": {
      "confirmBooking": true,
      "seatPreference": "window"
    }
  }
}
```

The `accept` action means the user provided the information, and `content` holds the values. Send the retry with a new `id` and echo any `requestState` exactly.